An Enterprise organization on usage-based billing can decide whether its members get an hourly view and breakdowns of their own Claude usage in Settings > Usage. The choice covers everyone in the organization at once. Team plan organizations and seat-based Enterprise organizations won't find this control, because it isn't shown to them. The control is a toggle named Member analytics.